Midway through setup, a privacy program manager named Tomás sees a short status list with different symbols beside each connected service. He plans to hook up the team chat next month and asks what the symbols mean and whether he will have to redo everything.

The cold-start-interview skill of the privacy-legal plugin (Anthropic's claude-for-legal repository) reports each integration with one of three markers:

- ✓ means connected and tested.
- ⚪ means configured but not verified, and the user is told to open MCP (Model Context Protocol) settings to confirm.
- ✗ means not found, shown with the manual fallback and how to connect.

After Tomás sets up Slack, he can re-run only the integration check, which does not repeat the interview:

```
/privacy-legal:cold-start-interview --check-integrations
```